A translational scientist hopes to add a look at blood markers and patient subgroups to a trial, though the study is not sized to settle those questions. How should the protocol present them? In Anthropic's clinical-trial-protocol skill, found in the anthropics/healthcare repository, such aims fit the exploratory rows of the Objectives and Endpoints table. The skill tells Claude to label them clearly as exploratory, meaning hypothesis-generating and not powered. Its examples are mechanistic biomarkers, sub-group analyses and correlative studies, in 1-3 rows if applicable.

Secondary rows are treated differently. For each of the 2-4 secondary objective and endpoint pairs, Claude states the objective clearly, defines the endpoint with its timing and justifies the choice. The skill's examples of secondary endpoints are safety, additional efficacy measures, quality of life and biomarkers.